`max_tokens` as a `stop_reason` calls for different handling depending on what the turn contains, when streaming with the Claude TypeScript SDK's beta tool runner. On a plain text answer, the loop simply ends and the runner returns the truncated text as the final message. On a turn with a `tool_use` block, the loop must be stopped so the tool does not execute on incomplete input, which can still pass schema validation.

```typescript
const message = await messageStream.finalMessage();
const hasToolUse = message.content.some((b) => b.type === "tool_use");
if (hasToolUse && message.stop_reason !== "tool_use" && message.stop_reason !== "pause_turn") {
  throw new Error("tool input cut off");
}
// Truncated text with no tool call needs no action
```